Adding a capability to some area of the Model Context Protocol brings that area's security expectations along with it. An extension that deals with authentication, for instance, has to implement every security best practice related to the area it builds on. The obligation is stated at MUST level for all MCP extensions in SEP-2133, the Extensions proposal created on 2025-01-21. That proposal reflects the design as accepted at Final status and does not include changes made to the protocol afterward.